An intern at a weather startup, Noor, has just compiled the team's Rust chatbot. She types `cargo run`, sees a single line of text and lands back at the shell, unsure how to tell the program which tool server to start.

The chatbot follows the Rust client in the Model Context Protocol (MCP) tutorial "Build an MCP client". Its `main` function treats every command-line argument after the program name as the command that starts the MCP server. With no arguments it prints `Usage: cargo run -- <server_script_or_binary> [args...]` and exits with status 1, which is what Noor saw.

She needs to put the usual server command after `cargo run --`:

```bash
# Python server
cargo run -- python path/to/server.py

# Node.js server
cargo run -- node path/to/build/index.js

# Executable server
cargo run -- path/to/server-binary
```